**Q: Is it true that the claude-quickstarts review crew won't block anyone's merges when I first install it?**

That's correct. The pull request review crew starts with this default in `crew.toml`:

```toml
mode = "observe"
```

In observe mode, the crew's comment and `report.json` say how many people it would ask to approve, but the only things it changes are its one comment and its neutral mark check. Your branch rules stay as they are. The crew's CI README advises watching a few weeks of pull requests before turning on enforce mode, and looking hardest at the pull requests that the crew would have let through with no person.